Apprentices using a locksmith training app sometimes see two paragraphs of Claude's answer, cut off mid-sentence and left on screen. The developer wonders whether the Claude API will send a signal that erases those paragraphs.

No such signal comes. This is a streaming refusal: safety classifiers check a response while it streams, and they can halt it for a possible policy violation after part of the text has gone out. Events the app already received stay as they were, so the API has no means of taking back displayed text.

Cleanup belongs to the app. It should keep track of the text shown for the current Messages API response and check the stop reason when the stream ends. When `stop_reason` is `"refusal"`, it removes those paragraphs and puts a message in their place, such as "This response was stopped. Try rephrasing your message."